A data scientist studying text preprocessing asks whether stripping details out of a message before a model reads it can make the model's answers worse. ASAPP, a customer service AI company, reported that it did. With its earlier AI provider, ASAPP used redaction, meaning it removed sensitive information before sending a request over the public internet and put it back into the response. Michael Griffiths, Senior Director, Data Science at ASAPP, described the cost in Anthropic's case study: "This redaction process introduced errors that impacted the quality of our AI interactions." He also gave the reason: "The modified text made it harder for the AI to reason correctly and generate appropriate responses." ASAPP later moved to Claude in Amazon Bedrock, which removed its need for the redaction pipeline.